Writing tests for a Zoom integration, a QA engineer needs fake failure responses that look like the real ones. She asks what a failed Zoom REST API call actually sends back.

The REST API common-errors reference in the partner-built Zoom plugin for Claude describes two shapes. A standard error holds a numeric `code` and a `message`:

```json
{
  "code": 300,
  "message": "Descriptive error message"
}
```

A validation error uses code 300 with the message "Validation Failed." and adds an `errors` array. Each entry names the rejected `field` and carries its own `message`, such as "Invalid field.":

```json
{
  "code": 300,
  "message": "Validation Failed.",
  "errors": [
    {
      "field": "start_time",
      "message": "Invalid field."
    }
  ]
}
```

She writes one fixture of each kind, so her tests cover responses with and without the `errors` array.